**Experienced with the Claude API, less so with AWS. Are there features that Bedrock supports but that I have to call differently, or that only some models get?**

Token counting and user profiles fit both descriptions on Amazon Bedrock's `bedrock-runtime` endpoint.

Token counting is available on select models. You reach it through Amazon Bedrock's own `CountTokens` API, and you call that API with an AWS SDK.

User profiles work on models that accept a user profile ID. The ID belongs in the request body, so don't send it in a header.

Because both features depend on the model, confirm your Claude model before you write the integration. Check the select-model list for token counting and the list of models that accept a user profile ID.